A marketing agency labels its projects by client, and a new client signed this morning. Ines, the operations developer, wants to check which choices already exist under that label and add one more from her TypeScript tooling.

In the Anthropic TypeScript SDK the label is a project tag key and the choices are its values. The beta subresource `client.beta.organization.apps.projectTagKeys.values` lists and creates them, and both methods take the tag key's ID first:

```ts
const values = client.beta.organization.apps.projectTagKeys.values;
const existing = await values.list(projectTagKeyID, { ...params });
const added = await values.create(projectTagKeyID, { ...params });
```

The two calls share the path /v1/organizations/apps/project_tag_keys/{project_tag_key_id}/values. `list` uses GET and returns a `BetaProjectTagValuesPageCursor`. `create` uses POST and returns a `BetaProjectTagValue` for the new entry.